Savings-ceiling order and application order are the two sequences in a Claude API cost report from `/claude-api cost-optimize`. The shortlist table sorts levers (cost-cutting options) by savings ceiling, the most each could save. The proposed diffs are numbered in application order: free wins -> effort/budgets -> model, where free wins lower cost without lowering output quality. To keep the table from being read as the diff sequence, it is captioned "ranked by savings ceiling, not application order."